An optional field left undefined, an invalid value, or a meeting number that has not been reduced to a digits-only string are all things to clean out of a Zoom Meeting SDK join request. Should the meeting then show rendering problems, trying safer default view settings is the suggested test. The partner-built Zoom plugin in Anthropic's knowledge-work-plugins repository groups this advice in its Meeting SDK preflight runbook under the label join payload hygiene.